`event.AsAny()` lets you type-switch on events from the streaming tool runner (beta) in Claude's Go SDK. When the event is an `anthropic.BetaRawContentBlockDeltaEvent`, a second switch on `Delta.AsAny()` separates `anthropic.BetaTextDelta`, read through `.Text`, from `anthropic.BetaInputJSONDelta`, read through `.PartialJSON`. This code, placed inside the event loop under `runner.AllStreaming(ctx)`, also prints a newline on `anthropic.BetaRawMessageStopEvent`.

```go
switch eventVariant := event.AsAny().(type) {
case anthropic.BetaRawContentBlockDeltaEvent:
	switch deltaVariant := eventVariant.Delta.AsAny().(type) {
	case anthropic.BetaTextDelta:
		fmt.Print(deltaVariant.Text)
	case anthropic.BetaInputJSONDelta:
		fmt.Print(deltaVariant.PartialJSON)
	}
case anthropic.BetaRawMessageStopEvent:
	fmt.Println()
}
```